**Which M3 fields give setup and run times**

When a Claude for Manufacturing skill needs operation times from the Infor M3 ERP, four fields supply them: `SetupTime`, `RunTime`, `UsedLaborSetupTime` and `UsedLaborRunTime`. Their unit is whatever the `### ERP scope` part of the plant's profile has recorded for M3. One more field looks like a shortcut but is ruled out entirely by `shared/erp-connectors.md`, because its values are not in hours despite the name. That field is `RunTimeHours`.